Imagine two services that both call Claude Haiku 4.5 on the Claude API, one configured with the dated model ID `claude-haiku-4-5-20251001` and the other with a shorter, undated name. Both reach the same pinned snapshot, because the short name resolves to the dated one. That short name is the convenience alias `claude-haiku-4-5`, and the Model IDs and versioning page explains how aliases and snapshots work.